Reviewing a colleague's slide deck, a data analyst named Oksana spots a gap: the deck cites a public benchmark with 15,246 attempts run but only 15,172 counted. She wants to know where the other 74 went and why they were dropped.

The benchmark is `sweep.jsonl`, part of the latency optimization results in Anthropic's Claude Cookbooks repository, where a task attempt is one try at one task. Attempts were left out by rule, in two cases:

- The cache was cold on the first request: 67 attempts.
- A request was tried again: 7 attempts.

Together these make 74, exactly the difference between the two totals. Every line in `sweep.jsonl` ran with prompt caching on, which is the setting in which the cold-cache rule applied. Oksana can add a footnote giving both rules and both counts.